When Claude has proposed revisions and you want them put into effect, remain in that conversation and write "Make those changes to the skill. Then show me the instructions." Seeing the revised text lets you reread it and point out whatever could still improve. Claude may be unable to make the edit on its own, and then a step-by-step guide is the thing to request. This finishes a round of improving a skill, the written instructions Claude opens for a matching job.